Kwame, an IT lead at an architecture firm, fixed his designers' Claude Code to Opus 4.8 on Amazon Bedrock. A colleague sends him a screenshot of the model menu offering earlier Opus versions that Kwame never turned on in their Bedrock account.

This is default behavior. On Amazon Bedrock and Google Cloud's Agent Platform, the `/model` picker can list versions older than the one pinned with an `ANTHROPIC_DEFAULT_*_MODEL` variable, including versions not enabled with the provider. With this pin, users on Claude Code v2.1.345 or later can also select **Opus 4.7** or **Opus 4.6 (1M context)**:

```bash
export ANTHROPIC_DEFAULT_OPUS_MODEL='us.anthropic.claude-opus-4-8'
```

Newer versions are treated differently: by default the picker hides the row for each newer version of the pinned model, unless the session is using that version or started on it. To hide the older rows too, Kwame can use the `modelPicker` key in managed settings.